**Default plugin marketplaces in third-party and standard Claude Desktop deployments**

Whether Claude Desktop includes the default plugin marketplaces depends on the deployment type: a standard deployment always has them, and a third-party deployment always goes without them. With that behavior fixed, the configuration key for turning them off had stopped doing anything, and the release of 2026-07-02, v1.18286.0, dropped it. The key that was removed was named `disableDefaultPlugins`.